# The Inventory Item in the Early Reachability Audit

The Early Reachability Audit is the second stage of the attack-surface-analysis pipeline in the Claude Security plugin for Claude Code. It produces a ranked inventory of sensitive or complex code paths that are *early*, meaning reachable before a boundary such as authentication, victim interaction or a protocol state transition.

An entry in that inventory marks an audit priority and is not a vulnerability. Listing a path claims no exploitability, and the severity of any individual bug noticed along the way is not the point of the exercise. This framing suits the code that the stage alone covers among the pipeline's three stages: code that is used, intended and impossible to gate. A session cannot be negotiated without parsing the hello message, so that parser has to stay early, and the only available response is to audit it in proportion to its exposure.

Entry to the inventory's counts depends on proof. Claude is told to compare every message type against every state across every configuration, but breadth does not relax the evidence rule: every claim needs a recorded trace, and each item's trace starts at a named entry point. Unproven items appear in a separate list and are excluded from all counts.

The completion checklist fixes what each item records:

- the boundaries it is early against;
- the configuration required to reach it, or none;
- its sensitivity properties;
- its complexity numbers;
- an intent class with recorded evidence: intended-early, unintended-early or unknown.

Intended-early means the path's function requires running before the boundary, and unintended-early means it does not. Items classed as unknown are queued for the user.